A Claude Code session can appear normal in another local session's listing, report nothing unusual about itself, and still be discarding the messages sent to it from other sessions. Refusing cross-session messages leaves no visible mark in either place on the same machine. For that reason the session's `/status` cannot confirm a refusal. Open the settings files that apply to the session and look for `crossSessionInbound` with the value `refuse`.